The 0.x to 1.x upgrade of the `anthropic` Python SDK is one migration, and the move to 2.x is another. The first ends at 1.x and keeps the project on Claude API version `2023-06-01`. The second is treated as an API version migration, since 2.x sends `2026-10-21`. A project that looks at the 2.x migration and decides to remain on 1.x follows the 0.x to 1.x upgrade instead.